**Q: We use Claude Platform on AWS. I assume I create a vault with the usual api.anthropic.com URL and API key?**

Both differ. For a Managed Agents beta vault (a credential store for agent sessions), you post to a regional AWS host and sign with SigV4 using AWS credentials:

```bash
curl https://aws-external-anthropic.$AWS_REGION.api.aws/v1/vaults \
    -H 'Content-Type: application/json' \
    -H 'anthropic-version: 2026-10-21' \
    -H 'anthropic-beta: managed-agents-2026-04-01' \
    --aws-sigv4 "aws:amz:$AWS_REGION:aws-external-anthropic" \
    --user "$AWS_ACCESS_KEY_ID:$AWS_SECRET_ACCESS_KEY" \
    -H "x-amz-security-token: $AWS_SESSION_TOKEN" \
    -H "anthropic-workspace-id: $ANTHROPIC_AWS_WORKSPACE_ID" \
    -d '{
          "display_name": "Example vault",
          "metadata": {
            "environment": "production"
          }
        }'
```

The region appears twice, in the hostname and in the `--aws-sigv4` string. Your access key and secret go in `--user`, the session token in `x-amz-security-token`, and the workspace ID in the `anthropic-workspace-id` header.